`No error output reached the runner` is a session failure on a Claude Code self-hosted runner (self-hosted environments are in public beta on Team and Enterprise plans). Look in the runner's log for a `child debug log preserved at` line for that session, and if it's there, read the file at the path it gives. If you use a wrapper script or a `command` hook, keep its stderr attached so the error output is visible the next time a session fails.